Ten days after giving a customer a different profile ID, a Claude Platform company offering zero data retention (ZDR) shouldn't switch that customer again. The cap is one change in any 30-day period, and the default expectation is no change. If a switch does happen, order matters: set the `efs_edc_20261119` eligibility mark on the new profile, using the `platform-efs-attestation-2026-11-05` beta, before any request carries its ID. These are the rules for replacing a user profile.